A survey-engineering app has three Claude workloads in one workspace: live chat with two different models, an overnight bulk job, and a long-running agent. The developer is labeling which ones fall under the workspace's zero-retention setup and is about to tick all three.

The workspace is configured for Enterprise Frontier Safeguards (EFS), which is in beta. EFS covers requests to the Messages API in that workspace regardless of model, so the chat requests to both models are covered.

EFS does not cover data that Claude Platform features store for their own use. The overnight job's Batch API results are outside it, and so are the agent's Claude Managed Agents sessions. Files API uploads and code execution containers are outside too. The exception holds even within a Messages API request, such as a chat turn that runs code in a container.